Tool result clearing on the Claude API takes tuning options beside its `type`. `trigger` gives the threshold past which clearing begins, `keep` gives how many tool uses remain afterward, the optional `clear_at_least` gives the fewest tokens to clear, and `exclude_tools` names tools to leave alone. None of them clears a call answered with `status: "running"`, or its results. The edit belongs in `context_management["edits"]` under the context editing beta `context-management-2025-06-27`; in Python:

```python
{
    "type": "clear_tool_uses_20250919",
    "trigger": {"type": "input_tokens", "value": 30000},
    "keep": {"type": "tool_uses", "value": 3},
    "clear_at_least": {"type": "input_tokens", "value": 5000},
    "exclude_tools": ["web_search"],
}
```